`"ask"` in the `evaluated_permission` field of a Claude Managed Agents (beta) tool-use event means that the call is paused until you approve or deny it. The neighboring `evaluation` object, which names the permission policy behind the outcome, gives one of two causes. The form `{"type": "always_ask"}` means the resolved policy requires approval for each call. The longer form below means the `auto` policy, where the server evaluates the call, reached no determination and handed the decision to you.

```json
{"type": "auto", "evaluated_permission": {"type": "ask", "reason_code": "indeterminate"}}
```